**Q: Where does the Claude Science desktop app put its files? I have a carefully tuned conda and R setup and want to know what it touched.**

The Claude Science desktop app (now closed, with Claude Science moved into Claude) keeps your data in a single folder in your home directory. That folder is `~/.claude-science` on macOS and Linux, and `%USERPROFILE%\.claude-science` on Windows.

The program lives elsewhere. On Linux, the `claude-science` command installs to `~/.local/bin`. On Windows, the app installs to `%LOCALAPPDATA%\Programs\ClaudeScience` and adds that folder to your user PATH. Beyond those changes, it doesn't modify your existing conda installation, your R libraries, or your shell configuration.